When a dynamic workflow run on a self-hosted Claude Managed Agents server with default settings asks for more than 1,000 agents in total, the run ends in an error. That ceiling counts every agent the run starts, not only those active at one moment. A server using `store.backend: postgres` can raise it as far as `10000`, while one using `memory` stops at `2000`; either can lower it to `1`. The setting to change is `workflows.max_agents_per_run`, whose environment variable is `CMA_WORKFLOWS__MAX_AGENTS_PER_RUN`.